**My call to `https://auth.claude.com/v1/oauth/revoke` came back with an empty `revoked_connection_ids`. Was the user unlinked?**

Not by that request. In the Sign in with Claude beta, the revocation endpoint lists the sign-in connection (the link between your app and the user's Claude account) that it ended:

```json
{
  "revoked_connection_ids": ["ocon_01HV9Z"]
}
```

An empty list means your request unlinked nothing. The connection might have ended already, or the token you sent might not meet the sign-in revocation rules. So an empty result doesn't prove the link is gone.

If it might still be active, unlink it in the Claude Console, or have the user unlink your app on claude.ai in **Settings > Account** under **External apps you signed in to with Claude**.